A sailing club's script prints a morning briefing written by Claude, and it hangs up as soon as the text block finishes. The briefing looks fine, but the script's columns for token count and stop reason are always blank.

It disconnects two events early. For a simple text reply, the Claude API's raw Server-Sent Events arrive in this order:

1. `message_start`
2. `content_block_start`
3. `content_block_delta`, for each token or chunk
4. `content_block_stop`
5. `message_delta`
6. `message_stop`

The content block events sit between `message_start` and `message_delta`. Since `message_delta` comes after `content_block_stop`, and it is the event containing `stop_reason` and usage, closing at step four loses both. The script should keep reading until `message_stop`, which fires once and ends the stream.